**Worked example: where the tokens go in traditional tool calling**

The figures below come from the run without Programmatic Tool Calling (PTC) in the Claude Cookbook's PTC tutorial of November 24, 2025. The agent was written in Python against the Claude API, used `claude-sonnet-4-6`, and had to find engineers who exceeded their Q3 travel budget in a mock expense system.

| Response | Tools requested | Input tokens | Output tokens | Total |
|---|---|---|---|---|
| First | `get_team_members` | 1,859 | 85 | 1,944 |
| Second | `get_expenses`, eight times | 2,473 | 497 | 2,970 |
| Third | `get_custom_budget` | 51,744 | 290 | 52,034 |

**Why eight calls were needed.** `get_expenses` looks up one person in one quarter. Its inputs are `employee_id` and `quarter`, for example `{"employee_id": "ENG001", "quarter": "Q3"}`. A team running from ENG001 to ENG008 therefore needed eight invocations. Once the first step had supplied the team list, `claude-sonnet-4-6` placed all eight in its second response.

**What the requests cost.** Asking was cheap. The response holding the eight calls read 2,473 tokens and wrote 497, for 2,970 altogether.

**What the answers cost.** Each `get_expenses` call can return several hundred records with receipt URLs, approval chains and merchant details. The agent sent all eight raw results back to the model, and the following request measured 51,744 input tokens, which is 49,271 more than the one before.

PTC addresses that third row. With it, Claude writes code that calls the tools in the code execution environment and strips out irrelevant data before anything enters the context window, the text that the model reads on a request.